A developer who wants to enhance Claude's capabilities with knowledge from a specific domain can learn one way to do it, Retrieval Augmented Generation (RAG), from a guide that Anthropic publishes on GitHub. That guide is titled "Retrieval Augmented Generation with Claude". To find it, open the anthropics/claude-cookbooks repository and go to the folder `capabilities/retrieval_augmented_generation/`.